**Status of Commercial Counsel plugin output**

The README of the Commercial Counsel plugin in Anthropic's claude-for-legal repository states: "Every output is a draft for attorney review — cited, flagged, and gated — not a legal conclusion." It divides the labor between software and lawyer. The plugin reads the documents, applies the team's playbook, finds the issues and drafts the memo. A lawyer then reviews, verifies and decides.